**A colleague says Claude batches are HIPAA eligible. Right or wrong?**

*We were chatting about Claude Platform features over lunch, and a coworker insisted that the batch endpoint counts as HIPAA eligible since it only carries ordinary Messages requests. I wasn't so sure. Who has it right?*

Your doubt was well placed. Batch processing through the `/v1/messages/batches` endpoint is not eligible for HIPAA coverage. That endpoint belongs to the Message Batches API, the way Claude Platform takes large volumes of Messages requests and processes them asynchronously, and its HIPAA status is simply not eligible. It has the same status for zero data retention. Batch request and response data is stored for up to 29 days after the batch is created.